# Comparing Five Interactive Connectors in Claude

On November 10, 2026, Anthropic described what users can do with several tools that work as interactive connectors in Claude, meaning tools that can be opened and used inside Claude itself. The table summarizes Anthropic's descriptions.

| Tool | Works with | What the user can do |
|---|---|---|
| Adobe | Photos and PDFs | Have Claude retouch, edit and add effects to photos, or highlight, edit and redact PDFs |
| Atlassian | Confluence pages | Open a page beside the chat, have Claude write and edit, and review the changes live on the page |
| Box | Box files | Open a file beside the chat, have Claude revise it, and compare versions side by side before keeping the changes |
| HubSpot | Pipeline tasks and follow-ups | Prioritize them, then act on them in Claude |
| Notion | Docs and databases | Have Claude create one, then build it while chatting or edit it personally without leaving Claude |

The descriptions differ in how review is presented. For Atlassian, the user watches Claude's edits live on the Confluence page. For Box, the user sees the versions next to each other before deciding to keep the revision. Notion's entry begins with creating something new, a doc or a database, while HubSpot's begins with ordering tasks and follow-ups.

These five are only some of the available tools. Anthropic said the rollout was starting with a small group from its directory, naming Asana, Canva, Carta, Dropbox, monday.com, Smartsheet, Vercel and Webflow among them. Figma, Harvey and Shopify were still building their integrations, according to Anthropic.